**Q: I thought `/claude-api hillclimb` was how you create an eval for Claude API cost testing. Is that wrong?**

That's a different subcommand. To create one, use `/claude-api build-eval`, which produces a fuller eval than the minimal recipe inside the cost-optimization workflow (`/claude-api cost-optimize`).

Once an eval exists, you have two routes. The cost workflow's validation step measures the shortlist of levers you already have, one change at a time against the eval, keeping or reverting each. Alternatively, `/claude-api hillclimb` with the goal "Cut cost per request" runs its own search. Pick the validation step to test the candidates already ranked in your report, and hillclimb when you want an independent search.